Asking Claude one question and printing the answer takes three moves in code: build a client, make one request, and filter the reply's content blocks down to text. The request needs three inputs, namely a model (`claude-opus-5-6`), a max tokens setting (1000) and a list of messages with a single user entry. A developer who learns this sequence in one language will recognize it in the others, because the Claude API quickstart follows it for the Anthropic Python, TypeScript, C# and Go SDKs. Here it is in TypeScript:

```typescript
import Anthropic from "@anthropic-ai/sdk";

const client = new Anthropic();
const message = await client.messages.create({
  model: "claude-opus-5-6",
  max_tokens: 1000,
  messages: [{ role: "user", content: "Name three renewable energy sources." }]
});
for (const block of message.content) {
  if (block.type === "text") {
    console.log(block.text);
  }
}
```